An interruption does not force a user to begin a protocol again, because a simple restart is meant to continue from the last step that finished. The user sees where things stand at startup: provided the file `waypoints/intervention_metadata.json` is present, the welcome screen reports the intervention name, whether it is a device or a drug, which steps are completed and which step comes next. This resume capability is a design feature of the clinical-trial-protocol skill in the anthropics/healthcare repository, published by Anthropic on GitHub.